**Our router picks among Opus, Sonnet and Haiku. Which of them take a fallback list?**

Ten models support server-side fallback, the beta (header `server-side-fallback-2026-07-01`) that retries a refused request on another model:

- Opus: `claude-opus-5-6`, `claude-opus-5-5`, `claude-opus-5`
- Sonnet: `claude-sonnet-5-6`, `claude-sonnet-5-5`
- Fable: `claude-fable-5-2`, `claude-fable-5-1`, `claude-fable-5`
- Mythos: `claude-mythos-5-2`, `claude-mythos-5-1`

Claude Haiku 5.5 has no fallback models. If your router attaches a fallback list to a Haiku 5.5 request, the API answers with this 400 error, where `{model}` is the requested model:

```text
'{model}' does not support the `fallbacks` parameter.
```

On that route, remove `fallbacks` from the request and do the retry in your own client.